More than 600 million monthly sessions (written as "600M+") were being served by software built on one platform, according to the description of a Code with Claude session. That platform was Lovable, and the number reflected usage at the time of the talk. The speaker was Fabian Hedin, Lovable's Cofounder and CTO, whose session was titled "How Lovable vibecodes production software at scale".